A freelance developer is building a booking site for a yoga studio and does most of her work in Claude Code. The screens still have to be designed and built, and she wonders whether she can handle that part from the same place.

The Claude plugin marketplace lists a plugin for this job, called Kombai. Its description reads: "Design and build user interfaces with the installed Kombai desktop app from Claude Code." The listing marks Kombai as Anthropic verified.

One condition applies to her setup. The plugin works with the Kombai desktop app, so that app has to be installed. With the desktop app in place, she can use the Kombai plugin from Claude Code to design and build the studio's user interface. The listing is at https://claude.com/marketplace/plugins/kombai.